`listener_notification`, `listeners_update` and `listener_toggle` are the three WebSocket message types defined in the Listeners specification of the email-agent demo (anthropics/claude-agent-sdk-demos, TypeScript). They concern listeners, the event-driven scripts that react to email events. A `listener_notification` message is sent when a listener is triggered. A `listeners_update` message broadcasts the active listeners. A `listener_toggle` message goes from client to server and enables or disables a listener. The name of each message appears in its `type` field.